# Five ways to take something away: a comparison of Claude API organization endpoints

Several endpoints in the Claude API beta reference remove, detach or retire an organization resource. They differ in method, path and conditions.

| Operation | Request |
|---|---|
| Delete Invite | `DELETE /v1/organizations/invites/{invite_id}` |
| Archive Service Account | `POST /v1/organizations/service_accounts/{service_account_id}/archive` |
| Remove Workspace From Service Account | `DELETE /v1/organizations/service_accounts/{service_account_id}/workspaces/{workspace_id}` |
| Remove Federation Rule Workspace | `DELETE /v1/organizations/federation_rules/{federation_rule_id}/workspaces/{workspace_id}` |
| Delete External Storage | `DELETE /v1/organizations/external_storage/{external_storage_id}` |

Delete Invite deletes a pending invite, and `GET` on its path retrieves an invite by ID.

Archiving is the only one of the five that uses `POST`. The account itself is read with `GET` and updated with `POST` at `/v1/organizations/service_accounts/{service_account_id}`, while `POST` and `GET` on its `/workspaces` subpath add and list workspaces. These service account calls and Remove Federation Rule Workspace need an OAuth access token with the `org:admin` scope, from `ant auth login --scope org:admin` or a workload identity federation rule. They do not accept Admin API keys.

Deleting External Storage, a registered bucket in the organization's own cloud account, has the most conditions. Deletion is immediate for storage that is pending configuration, available, or active but never attached, unless an Enterprise Frontier Safeguards workspace policy lists it. Other storage receives a 400 explaining the next step. For `draining` storage, that 400 may signal that the delete began an irreversible removal. Getting the storage settles the question: if `status.removal_started` is true, a later delete finishes the job.